The ⋯ menu on a session's row, among a flagged agent's risk detection findings in Claude Managed Agents, contains **Dismiss session**. An administrator uses that command when the flag on the session is a mistake. Once clicked, the dismissal stands for good, because a dismissal can't be undone.